# Decision Guide: Which Tools to Connect to Claude Tag

A Claude Tag connector gives Claude its own credential for a tool so that it can work there from Slack channels. To choose the first connectors, match the work your teams already do to one of the six categories below. A tool outside these categories is still eligible, because any service with an HTTP API can be added.

| If your team needs | Category | Example services | Recommended access |
| :- | :- | :- | :- |
| Answers grounded in design docs, runbooks, and prior decisions | Knowledge and docs | Google Drive, Notion, Confluence | Read |
| Help in repositories | Code | GitHub, GitLab | Read and write |
| Data questions answered with charts in the thread, and recurring reports | Data warehouse | BigQuery, Snowflake, Redshift | Read |
| Logs, metrics, and errors for debugging and incident work | Monitoring | Sentry, Datadog, PagerDuty | Read |
| Tickets filed and status updates posted where work lives | Issue tracking | Linear, Asana, Jira | Read and write |
| Pipeline and customer state for account questions | Go-to-market | HubSpot, Gong, Salesforce | Read |

The two code hosts add different things. On GitHub, Claude gains branches, pull requests, review, and CI follow-up through the Claude GitHub App. On GitLab, it gains issues, merge request comments, and pipeline checks through the GitLab API.

Four categories call for read access and two call for read and write. Wherever the table says read, issue a read-only credential, since Claude can never exceed what the key allows.